The worker sits in the middle of every call to an internal Model Context Protocol (MCP) tool that Claude Managed Agents (beta) uses as a custom tool. Its job, running in your self-hosted sandbox, is to pass an allowed call along its open MCP session to the server on your network and then report the server's reply. What sets it in motion is an `agent.custom_tool_use` event from the agent, and the reply is posted as a `user.custom_tool_result` event.